A network administrator at a shipping insurer routes outbound traffic through a proxy and blocks direct connections at the firewall. He has set `HTTPS_PROXY` and allowed the company's Git host for agent sessions, but the agent server still can't reach the host.

A self-hosted Claude Managed Agents server connects to the Git host directly. The server relays Git traffic for sessions, and that traffic doesn't use `HTTPS_PROXY`, so the proxy setting doesn't carry it past the firewall.

The administrator needs to change the network so that it allows the connection from the self-hosted server to the Git host. This is in addition to listing the host under `git.allowed_hostnames` in the settings file, because sessions can use only allowed hosts.